**`projectName`, `environment` and `logRetentionDays`**

`projectName`, `environment` and `logRetentionDays` are CDK context variables of Anthropic's archived `riv2025-long-horizon-coding-agent-demo`, passed as `--context key=value` when deploying infrastructure.

| Variable | Default | Effect |
|---|---|---|
| `projectName` | `claude-code` | Prefix for all AWS resource names |
| `environment` | `reinvent` | Suffix that affects secret paths and the stack name |
| `logRetentionDays` | `7` | CloudWatch log retention period |

Each of the three has a default value, so a deploy that omits them uses the values shown.